**`CLAUDE_CODE_DISABLE_FEEDBACK_SURVEY`**

`CLAUDE_CODE_DISABLE_FEEDBACK_SURVEY=1` disables Claude Code's session quality surveys, the "How is Claude doing this session?" prompt.

```bash
export CLAUDE_CODE_DISABLE_FEEDBACK_SURVEY=1
```

Surveys are on by default on all five providers: the Claude API, Google Cloud's Agent Platform, Amazon Bedrock, Microsoft Foundry and Claude Platform on AWS. The same variable applies to each of them. On a signed-in Claude apps gateway session, the gateway credential already disables survey ratings to Anthropic.